An architecture firm plans to launch its drawing-conversion agent with open internet access and tighten the network rules a month later, once sessions have piled up plenty of converted files.

With self-hosted Claude Managed Agents on Kubernetes, that order costs data. The setting involved is `egress.mode` in `cma-values.yaml`, which controls what sandbox pods can reach and takes `closed`, `gateway`, or `publicInternet`. After a change to or from `closed` or `gateway`, existing sandboxes stop working, and replacing them deletes their `/workspace` files. The firm's planned move from `publicInternet` to either narrower mode is such a change.

Choose the mode before running real sessions. If an existing install must switch to `closed` anyway, every session's `/workspace` files are permanently deleted, even those of finished sessions, so let running sessions finish and copy the needed files first.